The `ai-tool-handoff` skill, part of the corporate-legal plugin in Anthropic's claude-for-legal repository, attaches a privilege warning to its QA summary. The summary is derived from VDR (virtual data room) documents that are privileged, confidential, or both, so it inherits their privilege and confidentiality status. The skill cautions that "distribution beyond the privilege circle can waive privilege" and directs that the summary be stored with the matter's privileged files.